Do you need a "please begin" message after setting a graded goal in Claude Managed Agents (beta)? No: do not send one, because the agent is already working once the goal arrives. Only a generally worded goal needs a companion message. "Fixes the reported bug" depends on the report, so a `user.message` holding it goes ahead of the goal, both within the same `initial_events` array. In all other cases `user.define_outcome` is sent alone.